At a consulting practice, four analysts ask Claude to help with client assessments, and each gets a differently shaped result because each explains the firm's approach in their own words. The managing partner, Tobias, wants to know whether building something formal is worthwhile.

Custom skills for Claude, which are expertise packages that an organization writes to teach Claude how it works, suit four goals. They codify a team's specific methodologies, apply the same standards across all interactions, automate workflows by chaining multi-step processes, and keep proprietary methods secure. Tobias's case matches at least three: the assessment method lives in people's heads, outputs vary by analyst, and the work runs through several steps from intake to summary. He would have the method written once into the skill's `SKILL.md` instructions, with examples and rules, instead of relying on four separate explanations.